A craft-brewery software vendor has a dozen Claude Managed Agents (beta) agents, created at different times, and wants one script to stop them all from consulting a second model. That second model is the advisor, which an agent's primary thread can ask for guidance mid-turn. The script would send every agent this `multiagent` value:

```json
{"type": "multiagent_20261001", "advisor": {"type": "disabled"}}
```

The script has to check each agent's multiagent type first. This block removes the advisor only from agents already on `multiagent_20261001`. For an agent on the older `coordinator` type, it counts as a change of type, which replaces the whole block. The `agents` list is dropped, and `subagents` and `workflows` take their defaults, which are on. For those older agents, resend the `coordinator` block without the advisor entry in `agents`, or send `"multiagent": null` if the advisor was the only entry.